Two Claude API organizations can both use customer-managed encryption keys while only one of them has organization webhooks (beta), the feature through which Anthropic sends organization events to a URL you register. Eligibility is decided by the first case that fits, and one case is checked ahead of the encryption key case: whether HIPAA readiness is enabled. The organization that has it enabled can't use organization webhooks, whatever its access to customer-managed keys.